**Q: Can Claude Mythos 5.2 read screenshots? And could it draw a picture back? Also need the size limits.**

Screenshots are fine as input, since Claude Mythos 5.2 takes both text and images. It will not return a picture, because its output is text only.

There are two size limits to know. The context window is 1M tokens. The maximum output is 128K tokens, which is the limit for the synchronous Messages API. You could, for example, send a long log file together with several dashboard screenshots and receive a written analysis of up to 128K tokens. These specifications match Claude Fable 5.2, and Claude Mythos 5.2 is open only to organizations verified through Anthropic's verification programs.